A computer science student named Tomás has never worked on someone else's project. He wants a working copy on his own machine, with dependencies in place, so that he can start changing code.

He picked Claude Code Action, the GitHub action in anthropics/claude-code-action that answers questions and implements code changes on pull requests and issues. Its contributing guide gives the setup in three steps. First, Tomás forks the repository on GitHub and clones his fork, putting his own username in the URL:

```bash
git clone https://github.com/your-username/claude-code-action.git
cd claude-code-action
```

Second, he installs the dependencies with Bun, the runtime that the project lists as a prerequisite:

```bash
bun install
```

Third, he sets his Anthropic API key, which the project needs for testing, as an environment variable:

```bash
export ANTHROPIC_API_KEY="your-api-key-here"
```